**Q: My model comparison spreadsheet has a single column, "got it right." I'm running our own prompts through Claude Sonnet 5.6 and Claude Opus 5.6. Is that column enough?**

It covers one of three things to measure. When you compare Claude models on your application's actual prompts and data, track all of these:

- **Accuracy of responses**, which is the column you already have.
- **Response quality**, which deserves a column of its own.
- **Handling of edge cases**, so your test set should include the unusual inputs as well as the typical ones.

Score each model on all three. After that comparison comes one more step in deciding whether to upgrade or change models: weigh the performance results against what each model costs.